**Q: Our team already pipes Claude Code traces into our observability tool. Now we're building our own agents on the Claude Platform, and I'm assuming those will need a separate place to look at. Is that right?**

No, a separate place isn't needed. If you already send Claude Code or Cowork traces to an observability tool, the agents you build on the Claude Platform can show up in that same tool. This comes from the OpenTelemetry (OTel) traces that Anthropic announced on October 14, 2026, for Claude Managed Agents, the Messages API, and Anthropic SDKs, which can be sent to any OTel tool.